**I assumed `/clean_gone` would pick up any branch whose PR has been merged, but it finds nothing. Isn't merging enough?**

No. In Anthropic's Commit Commands Plugin, `/clean_gone` deletes local branches marked as [gone], and a branch shows that status only after it has been deleted from the remote. A merged branch that still exists on the remote won't be marked. If the remote branches have been deleted and the command still finds none, the README advises updating your remote tracking information:

```bash
git fetch --prune
```

So there are two things to check when `/clean_gone` comes up empty: that the branches were really deleted from the remote, and that your local repository's remote tracking is up to date.